# How to Complete the House Style Pillar as In-House Counsel

"Pillar 3 — House style" is the part of the in-house path of `/cold-start-interview` that records how a legal team writes. The skill is the setup interview of the litigation-legal plugin in Anthropic's claude-for-legal repository on GitHub.

**1. Offer existing documents first.** The skill has Claude begin by asking for a house-style guide, a template board memo, a hold-notice template or exemplar demand letters. You can paste the contents, share file paths, or say "no". The structured questions are walked only if you have none of these.

**2. Describe your memos.** For the board or audit committee memo, give the format, tone and cadence; a recent memo is a useful sample, and a redacted one is fine. For the reserve memo, give the format and the approver.

**3. Describe directives and escalation.** Outside counsel directives cover email format, cadence and budget posture. Escalation covers channel norms and the subject-line convention.

**4. State your privilege conventions.** Three items are captured: how documents are marked, the default posture on subjective calls (mark and flag), and the review mechanic, which is inline, queue or both. The `/privilege-log-review` skill applies your marking rules and review mechanic on every privilege-log pass.

**5. Explain your legal hold practice.** Give the template, the issuance protocol and the refresh cadence, and share the hold template if you have one. The `/legal-hold` skill issues, refreshes and releases holds using that house template.

**6. Consider the closing offer.** If you uploaded no guide or templates, Claude is told to offer to write your house-style rules up as a standalone style memo.